**Is testing a multilingual Claude app in English enough?**

*Our English test suite passes, and Anthropic's benchmark numbers for other languages look close to English. Can we ship Arabic, Bengali and Swahili on that basis?*

An English pass doesn't measure those three languages. For a multilingual Claude application, define success criteria, meaning what a good output looks like for your task, and then measure output quality in each language you support. General evaluation methods work for this, and Anthropic's guide "Define success criteria and build evaluations" describes them. The reason to check every language is that Claude's performance varies by language. Claude Haiku 5.5, for example, scores 96.6% of its English Global-MMLU result in Arabic, 95.4% in Bengali and 94.0% in Swahili, measured zero-shot with adaptive thinking at `max` effort.